A new hire on the inside sales team, Amara can view deals but is not allowed to delete them. Her team lead wonders whether giving her an AI assistant that can edit customer records would let her do things her login normally blocks.

With the Zoho CRM connector for Claude, the marketplace listing says it would not. Sign-in to the connector uses OAuth. Every action follows the user's Zoho CRM role and permissions, so Claude can only do what that user's account allows. The connector can delete records in general, but when Amara signs in with her own account, Claude is held to her role. If her permissions exclude deleting deals, Claude cannot delete them for her, and the limits her team lead already relies on still apply.